Starting an MCP (Model Context Protocol) server from inside the MCP Inspector, the Python MCP SDK's browser debugging tool, works differently depending on the Inspector version. Someone following version 1 screenshots will look for a button labeled "Connect". In version 2, which `mcp dev` now launches, the equivalent action is to find the server's card and turn on its switch.